**Comparison: SK Telecom's In-Call Assist and Post-Call Processing**

SK Telecom (SKT) deployed two key customer support solutions powered by Claude in Amazon Bedrock. One helps agents during a call, and the other handles the routine work that follows. The details below come from Anthropic's case study of SKT, which does not specify a Claude model version.

| | In-Call Assist | Post-Call Processing |
|---|---|---|
| What it does | It gives agents real-time document search and answers, and it delivers relevant information automatically. | It automates summarization, topic classification, to-do list generation and sentiment analysis. |
| Stated benefit | It reduces the cognitive burden on overwhelmed agents. | It streamlines the workflow while ensuring quality. |
| Role of people | Agents receive the information and answers. | Humans maintain oversight of the results. |
| Reported result | Human agents' quality rating of LLM responses increased by 34%. | Response quality is approximately 89% of that of human agents. |

The two results cannot be ranked against each other. The 34% figure is a rise in how agents rated large language model (LLM) responses in in-call assistance, whereas the 89% figure compares post-call output with the work of human agents.

People stay involved in both solutions, which matches what Eric Davis, Head of AI Tech Collaboration Group at SKT, calls "IA," or intelligence augmentation. Davis said the company saw that its customer service agents were "stressed, overwhelmed" and wanted "human-in-the-loop technology to make their lives better." In his words, the approach is "not meant to replace jobs" and is instead "meant to augment the experience."